Sales staff at a furniture retailer have seen the company's API-based stock assistant look up showroom inventory from internal servers. Now they want the same lookups while chatting in claude.ai, and they ask the developer to reuse the connection he already built.

His existing connection is an MCP tunnel on Claude Platform, a research preview on the Claude API. It connects a workspace to private Model Context Protocol (MCP) servers for Claude Managed Agents and the Messages API. Reaching those servers from claude.ai takes a different setup: a separate MCP tunnel in Claude Enterprise.

The developer should plan that second tunnel as its own deployment. The Claude Enterprise tunnel has its own network requirements and its own security model, so the firewall rules and security layers he worked out for the Claude Platform tunnel shouldn't be assumed to carry over.